**Why the AWS Terraform deployment of Claude apps gateway skips a placeholder first pass**

Deploying first with placeholder config and filling it in later is not part of the AWS Terraform example for Claude apps gateway in anthropics/claude-code, unlike the GCP example. One reason is that the configuration is baked into the image. The other is that the gateway's address is known in advance: it is an internal hostname that the operator picks, with an ACM certificate already in hand. That hostname is the value entered as `public_url` in `gateway.yaml`.